A month of work by two PhD data scientists produced a system for classifying support tickets, and Claude was able to equal or surpass it with little engineering effort. Anthropic's case study uses this episode to show where traditional machine learning approaches fell short. It comes from the early experiments of Kodif, the customer support automation platform that went on to select Claude in Amazon Bedrock and whose CEO singled out Claude 3.5 Sonnet for accuracy.